Priya, a backend developer at a logistics firm, has been asked to set up a new database for tracking shipments. Her team has settled on AlloyDB Omni, and she wonders whether Claude can help with creating the database and then working with the records inside it.

The Claude plugin marketplace lists a plugin named AlloyDB Omni for this purpose. The listing describes it in one line: "Create, connect, and interact with an AlloyDB Omni database and data." That covers the stages Priya has ahead of her: making the database, connecting to it, and interacting with it and the shipment data it holds.

The plugin is marked Anthropic verified. To find it, Priya opens its marketplace page at claude.com/marketplace/plugins/alloydb-omni, which carries the description and the verification label.